Putting a `claude_chat_...` ID where a file ID belongs is one way to trigger a 400 while retrieving a generated file from the Claude Compliance API. The `invalid_request_error` message reads `Invalid claude_gen_file_id format` and echoes the offending value, which shows what the client actually sent. To get a generated file's content or metadata, take the ID from the chat message's `generated_files` array. All IDs listed there are valid for the generated-file endpoints under `/v1/compliance/apps/chats/generated-files/*`.